REVIEW.md in anthropic-sdk-typescript flags as Important a new runtime check of an API response, including a model's tool input, or a new runtime type check of input the caller's types cover, where the code could go on without it. A clearer error for a value that would fail anyway is no justification, nor is idiom or robustness. Exemptions: null checks on optional values; values deciding security or permission questions; a tool runner parsing a model's tool input into the tool's declared type; and reading into an error body that may not be an object, where that read would otherwise throw, with the fields passed through as-is.